Enterprise Frontier Safeguards (EFS, in beta) is turned on after approval through a vendor's link with these steps on the company's side:

1. Read what getting access changes.
2. In the Verification Portal (https://portal.anthropic.com), open **Enterprise Frontier Safeguards** under **Programs** and click the setup button shown, such as **Finish setup**.
3. Answer whether each organization is for internal use or customer use.
4. Confirm the program requirements and accept the terms.

The vendor then connects the company's bucket and key and turns on EFS in its product.